**Getting an alert when an overnight run stops on an error**

Fatima's agent summarises warehouse inventory every night using the TypeScript Agent SDK. Some mornings the summary is missing and her log says nothing useful. She wants the error and whatever the assistant last wrote.

The `StopFailure` hook event is a separate event from `Stop` and has its own input type. A callback for it receives a `StopFailureHookInput` with `hook_event_name: "StopFailure"`. The required `error` field has the type `SDKAssistantMessageError`. Two optional strings come with it, `error_details` and `last_assistant_message`.

```typescript
function alertOnFailure(input: HookInput) {
  if (input.hook_event_name !== "StopFailure") return;
  console.error("error:", input.error);
  if (input.error_details) console.error(input.error_details);
  if (input.last_assistant_message) console.error(input.last_assistant_message);
}
```

Fatima builds her alert around `error`, since it is the only one of the three fields that is always present, and appends the other two when they exist.